Code that collects PDF page images after a tool call has finished by looking in `file.outputDir` needs updating for release 0.3.335 of the Claude Agent SDK for TypeScript. The images should instead be taken from `tool_result`, or read inside a `PostToolUse` hook, provided that it is one the call waits for. This applies to PDF page results from the Read tool.